**Handling keys and tokens for Claude in GitHub workflows**

For organization-wide access, environment secrets are the recommended mechanism. Keys and tokens should be rotated on a regular basis and must never end up in version control. Inside a workflow, the credential is always referenced through a secret expression, either `${{ secrets.CLAUDE_CODE_OAUTH_TOKEN }}` for a Claude Code OAuth token or `${{ secrets.ANTHROPIC_API_KEY }}` for an Anthropic API key. These are the authentication best practices published in the setup guide for the Claude Code Action.